# Briefing: The build-mcpb Skill

**What it is.** build-mcpb is a skill, at version 0.1.0, in the mcp-server-dev plugin of the anthropics/claude-plugins-official GitHub repository. It deals with MCPB, a format that packages a local MCP server with its runtime so that users can install it as one file.

**When it is meant to trigger.** The skill's description lists requests such as "package an MCP server", "bundle an MCP", "make an MCPB", "ship a local MCP server" and "distribute a local MCP". A discussion of ".mcpb files" also counts, as does a mention of bundling a Node or Python runtime with an MCP server. One further trigger rests on the need and not the wording: the server interacts with the local filesystem, desktop apps or the OS, and it must be installable by someone who has not set up Node or Python.

**What it packages.** The format is a zip archive with the `.mcpb` extension. Inside is a `manifest.json` covering identity, entry point, config schema and compatibility. A `server/` directory sits beside it with the MCP server code and its dependencies; the skill's illustration shows `index.js` and a `node_modules/` folder, and notes that dependencies may be bundled or vendored. An `icon.png` completes the layout.

**How it ranks among distribution options.** The skill states near its opening that MCPB is the secondary distribution path. Remote MCP servers are what Anthropic recommends for directory listing, and the skill directs readers to https://claude.com/docs/connectors/building/what-to-build.